**Threat-modeling open egress: which directions matter?**

*Experienced with containers, new to Claude Managed Agents. Environment uses `unrestricted` networking.*

Model both outbound and inbound. Outbound, anything in the sandbox can leave it, including files, tool outputs, and any credentials or secrets you placed there. Inbound, the content the agent reads can contain instructions that change what it does next, which is called prompt injection. Webpages are the obvious carrier, but API responses and other fetched content count too. Under `unrestricted`, sandbox code can send requests to any host not on a general safety blocklist. Reduce the exposure with `limited` networking and an explicit host list, or, if open access is unavoidable, keep secrets and sensitive files out of the sandbox. Managed Agents is a beta feature.